An alert labeled "bad credentials" fires whenever a ferry operator's timetable-translation widget calls Claude from a passenger's browser. The on-call developer assumes someone revoked the key, yet the same key works in a server script.

The alert looks only at the status, a 401 `authentication_error`. The message says more, because it begins:

```
CORS requests are not allowed for this Organization
```

The Claude API returns this error even though the credential is valid. An organization or workspace setting blocked a browser request. Legacy zero data retention (Legacy ZDR) and HIPAA readiness are among the settings that do so, even for requests carrying `anthropic-dangerous-direct-browser-access: true`. No Claude Console setting overrides the block.

The block applies only to requests with an `Origin` header, which browsers add and server-side HTTP clients normally don't. The widget should call the operator's back end, which then creates a new request to the Claude API.